Oskar has two small Python helpers in his language-tutoring app, `add_user_message()` and `add_assistant_message()`, which add plain strings to the message list he sends to the Claude API. They worked until he let Claude call a dictionary-lookup function.

Helpers like these, when they support only a single text block, need updating once tools are involved. With tool use, Claude's assistant messages can hold several blocks, including a tool use block that names the function to call and its inputs. The helpers have to accept that richer content. One way is to store whatever content they receive:

```python
def add_assistant_message(messages, content):
    messages.append({"role": "assistant", "content": content})

add_assistant_message(messages, response.content)
```

Passing `response.content` keeps every block. Oskar should revise `add_user_message()` to handle multi-block content too.